**Q: Ctrl+R in Claude Code 2.1.129 shows me prompts from completely different repos. It's supposed to search only the current project, so this is a bug?**

No, it's intended. Claude Code 2.1.129 made the Ctrl+R history picker default to searching all prompts across all projects. This wasn't a brand-new behavior either: it matches how the picker worked before version 2.1.124.

You can still get the narrower view. Press Ctrl+S in the picker to limit the search to the current project or session. In short, Ctrl+R starts with everything you've typed in any project, and Ctrl+S cuts the results down from there.